**Q: For the claude-code-playground CLA, one company "controls" another only if it holds more than half the shares, yes?**

No. The claude-code-playground Individual Contributor License Agreement v2.2, made with Anthropic, PBC, gives three alternative meanings of "control," and any one suffices: (i) the power, direct or indirect, to cause the direction or management of the entity, whether by contract or otherwise; (ii) ownership of fifty percent (50%) or more of its outstanding shares; or (iii) beneficial ownership of the entity. Exactly 50% meets the share test, and the power to direct management counts separately. The term matters because entities linked by control are treated as a single Contributor.